`/setup-matt-pocock-skills` is the setup command of Matt Pocock's Skills, a plugin in the Claude marketplace. The user runs it once per repo, and it configures two things: issue tracking and documentation paths.

```
/setup-matt-pocock-skills
```

The plugin's usage instructions put this step first, with skills such as `/grill-me`, `/tdd` and `/to-spec` used afterwards.